A small firm writes monthly digests of malware research reports and plans to process its back catalog in one unattended run. The developer pencils in Claude Mythos 5.2 after seeing that it costs no more than Claude Fable 5.2.

The price reading is right. In the Message Batches API, which handles Messages requests asynchronously at half of standard prices, each Mythos model matches its Fable counterpart per MTok (million tokens). Mythos 5.2 costs $4 input and $20 output. Mythos 5.1 and Mythos 5 cost $5 input and $25 output.

Access is the difference. Claude Mythos models have limited availability: they are open only to organizations verified through Anthropic's verification programs, such as the Cyber Verification Program. To request access, the firm applies to the program that covers its use case. The Fable models carry no limited-availability label.